**Do I need two API calls to be strict about a screenshot but relaxed about a brand logo?**

One Claude Messages request handles both. The `oversized_image` setting inside `transformations` is per image, and each block is checked only against its own value. Mark the screenshot you'll click on with `"error"`, since its dimensions determine where the coordinates land. Leave the field off the logo, which keeps the default `"downsize"` behavior:

```json
[
  {
    "type": "image",
    "source": { "type": "base64", "media_type": "image/png", "data": "..." },
    "transformations": { "oversized_image": "error" }
  },
  {
    "type": "image",
    "source": { "type": "base64", "media_type": "image/png", "data": "..." }
  }
]
```

An oversized logo is resized automatically and triggers nothing. An oversized screenshot gets the whole request rejected with a 400 `invalid_request_error`.